**Decision Guide: Which Claude Workflow Fits a Quant Research Task?**

Anthropic's guide "The AI Investment Firm" names four main use cases for Claude in front-office quantitative research. Each one matches a different starting point. A signal, below, is a candidate trading idea tested in code.

**The starting point is an idea to test on the firm's own data and tools.** This is exploring and backtesting signals. Claude Code runs inside the research codebase, guided by a standing brief that covers the data catalog, the backtester, and the coding conventions.

**The starting point is a paper.** This is replication on internal data. Given the paper as a PDF, Claude Code rebuilds its methodology against internal data, attempts to reproduce the result, and runs out-of-sample and robustness checks. It finishes with a written verdict and code ready for review.

**The aim is to have agents propose and test the hypotheses.** This is running the research loop with agents. Hypotheses come from a planner agent, researcher agents write and test signal code in isolated copies of the codebase, and an evaluator agent scores each signal against the firm's criteria. The decision about which scored signals to pursue stays with the researchers, who review them.

**The starting point is an analyst's question.** This is querying an analyst assistant in plain English. Some firms have built such assistants in-house on Claude. The assistant writes the Python, builds the charts, and iterates on the analysis. Systematic managers pair it with batch pipelines that turn their archives of filings, transcripts, and news into features.